**`skipWebFetchPreflight` with cloud providers and gateways**

`skipWebFetchPreflight` is a Claude Code setting that, when `true`, stops the WebFetch tool from calling `api.anthropic.com` for its domain safety check.

```json
{
  "skipWebFetchPreflight": true
}
```

It matters on Amazon Bedrock, Google Cloud's Agent Platform, Microsoft Foundry, and signed-in Claude apps gateway sessions. In those setups Claude Code sends model traffic and authentication to the provider or gateway, not to `api.anthropic.com`, `claude.ai`, or `platform.claude.com`. Without the setting, WebFetch's check continues to go to `api.anthropic.com`.